`user_profile_id` on an Access Transparency record identifies the customer the record concerns, and a platform offering Enterprise Frontier Safeguards (EFS) reads that field first. When it is missing, the fallback is `resource_details.id`, a message ID that the platform matches against its own log of message IDs. A record that has neither field doesn't name a customer. The platform does this tracing itself, since the records are delivered to its Compliance API Activity Feed and not directly to customers.